A `200` status from the Claude Enterprise Plugins API download endpoint, `GET /v1/organizations/plugins/{plugin_id}/versions/{version}/content`, does not prove that the whole plugin archive arrived. An incomplete download can carry that same status. The response also does not state how large the archive is, so there is no advertised size to compare against. After each download, check that the saved `.zip` file opens.